**I keep one of my MCP servers in the same `docker-compose.yaml` as the Claude Enterprise tunnel containers. Any problem when I want to apply a change without dropping service?**

Yes. The no-gap change for a Claude Enterprise MCP tunnel runs a second Compose project from the same directory alongside the first, and it permits only three services in `docker-compose.yaml`: `setup`, `mcp-proxy` and `tunnel-client`. Your MCP server is an extra service, so this install doesn't qualify.

With an extra service in the file, you deploy the change with a gap, during which the host accepts no new requests until open calls have ended and the new tunnel client has connected. A separate condition also matters for your setup: MCP servers must not use the first project's Docker network.